**Structured approach for complex research**

The structured approach is a prompting technique Anthropic recommends when Claude's latest models, including Claude 4.6 and later, face a complex research task. The prompt asks for competing hypotheses, tracked confidence levels, regular self-critique and a maintained notes file. It helps Claude go through large corpora methodically and critique its findings iteratively. Anthropic's sample wording is:

```text
Search for this information in a structured way. As you gather data, develop several
competing hypotheses. Track your confidence levels in your progress notes to improve
calibration. Regularly self-critique your approach and plan. Update a hypothesis tree or
research notes file to persist information and provide transparency. Break down this
complex research task systematically.
```